To approve a queued piece of student work, send it back with a note, or edit it, a clinical professor passes one of three arguments: `--approve ID`, `--return ID 'note'` or `--edit ID`. Leaving the arguments off lists the pending items, organized by urgency and by student. Returning item `Q-004` with a comment looks like this:

```
/legal-clinic:supervisor-review-queue --return Q-004 "Check the service requirement — local rules changed"
```

The command invokes the `supervisor-review-queue` skill of Anthropic's Claude for Law School Clinics plugin, which works only under the "formal review queue" supervision style.